`/write-query` is the SQL-writing slash command in the Data plugin for Claude. According to the plugin's marketplace listing, it produces optimized SQL that follows best practices. The listing also says that the plugin as a whole writes optimized SQL for any dialect (a database's variant of the SQL language) and covers SQL best practices across dialects.